**The supplier of built-in tools changes with the environment type**

An agent's built-in tools come from your own worker process when Claude Managed Agents (beta) runs in a `self_hosted` environment. Depending on how the worker is built, it provides the `EnvironmentWorker` default set, the result of `beta_agent_toolset(env)`, or the `ant` CLI's set, which is fixed. When Anthropic runs the container instead, in a `cloud` environment, the built-in tools are delivered through `agent_toolset_20260401`.